Ines coordinates wedding events and is heading out to a venue visit while Claude works through her vendor list. She wonders what to say so that Claude will contact her phone.

With the /call Me plugin from the Claude marketplace, everyday phrasing is what the relevant component is meant for. The plugin includes call-me, which calls or texts the user's actual phone, iPhone or Android, and handles replies from the /call-me app. Its description says to use it when the user says things like:

- "call me"
- "ring me"
- "phone me if something comes up"
- "text my phone"

Before leaving, Ines can write "phone me if something comes up," which matches one of those phrases exactly. If she prefers a message, "text my phone" is also on the list. The plugin needs the /call-me app, and what she says or types comes back into the session.